A guitar repair shop retired its estimate-writing agent after a trial month. The freelancer who built it deleted every run, then noticed that the parts price lists he had uploaded were still around.

That is expected in Claude Managed Agents (beta). Deleting a session removes its history and the files the session itself produced. Three kinds of resource are not deleted with it:

- files you uploaded
- memory stores
- vaults

Each has to be deleted separately. To finish winding down the trial, the freelancer deletes the uploaded price lists, plus any memory stores and vaults he set up for the agent. The same rule helps a shop that keeps its agent: clearing out old sessions leaves those three resources in place.